**Decision guide: reading the `reason` on a `thinking_dropped` entry**

In the beta Messages API, a `thinking_dropped` entry in the response's `input_transformations` array (header `anthropic-beta: thinking-binding-controls-2026-08-01`) means that a `thinking`, `redacted_thinking` or `connector_text` block failed a binding check and was removed from the prompt. The `reason` names the check. Use it to decide what to investigate.

| `reason` | What it means | Question to ask |
|---|---|---|
| `organization_binding_mismatch` | The block was created under a different organization, and the requesting organization is not one of its additional organizations. | Which Anthropic organization, AWS account or Google Cloud project produced it? |
| `end_user_binding_mismatch` | The block was created for a different end user, or the consumer-organization binding removed it. | Whom was the block created for? |
| `model_binding_mismatch` | The requested model may not read the reasoning of the model that created the block. | Did the model change between turns? |
| `prefix_binding_mismatch` | The conversation preceding the block differs from the one it was created in. | Did earlier messages change? |

The rows are in order of precedence. A block that would fail several checks reports a single reason, the highest one in the table. An entry reading `end_user_binding_mismatch` therefore says nothing about the model or prefix checks, which the block may also fail.

Counts of `prefix_binding_mismatch` need care. That removal takes the rest of the turn's consecutive thinking blocks with it, and each one gets its own entry with that reason, so several entries can trace back to one mismatch.